**Q: Management called off the rollback while I was restoring self-hosted Claude Managed Agents on Docker Compose. Can I get the upgraded release running again?**

Yes, provided you haven't swapped the databases yet. The swap is the step that gives the restored database your current database's name. Until then, the backup goes into a separate `_restored` database, and you can return to the new release with two commands.

In the old Compose directory:

```bash
docker compose down
```

Then, in the new Compose directory:

```bash
docker compose up --build -d
```

Run both from the terminal that you prepared for the restore, as with every other `docker compose` command in the procedure.